Anthropic's AI-native SDLC playbook names three things that become true once the build phase runs faster than the traditional software development lifecycle (SDLC) allows for. First, the bottleneck moves to the steps on either side of build, mainly plan, review/test and deploy, which still run at human speed. Second, the controls stop matching reality: reviewing each line by hand can't keep up once agents write most of the diff. Third, governance costs increase, because exceptions still route through meetings and committees that meet weekly or monthly.